A lawn-care scheduling app lets crews check conditions before heading out. In the logs, its developer finds a forecast for New York, although the crew member typed only "What's the weather?" and named no city.

This is a known possibility in Claude's tool use. The app's `get_weather` tool requires `location`, and Claude, particularly Claude Sonnet, might guess values that the user never supplied. The `tool_use` block, which is Claude's structured request for the application to run a tool, can then look like this:

```json
{
  "type": "tool_use",
  "id": "toolu_01A09q90qw90lq917835lq9",
  "name": "get_weather",
  "input": { "location": "New York, NY", "unit": "fahrenheit" }
}
```

Both the place and the unit are guesses. Claude Opus is much more likely to ask for the missing parameter, and Claude Sonnet might ask when prompted to think before its tool request. None of this behavior is guaranteed.